**Self-check quiz: diagnosing Claude API refusals**

A refusal is a Claude API response whose `stop_reason` is `refusal`. Fallback retries the refused request on another model. Try each question before reading its answer.

**1. An application has fallback set up, yet a refusal reaches the user. With no other evidence, which cause is the best first guess?**

*Answer:* Every model declined. That is the most common cause. What came back is the refusal from the last model tried.

**2. How can the application tell which model issued that final refusal?**

*Answer:* It reads `model` in the response, which names the last model to decline.

**3. A team sets server-side fallback to `"default"` and expects every refusal to be rerouted. Where is the gap?**

*Answer:* Default routing depends on a recommended model, and some refusal categories have none. A refusal in one of those categories can be returned to the caller even though fallback is on.

**4. The team wants to resend such a request to another model in its own code. What must it confirm first?**

*Answer:* It must confirm that the refusal category allows a retry on another model.

**5. A user is in a message thread. One turn was declined, and each turn since has been declined too. What ends the pattern?**

*Answer:* Starting another thread ends it.

**6. A response has status 200, no exception, and an empty `content` array. What should the code have done before reading `content`?**

*Answer:* It should have checked whether `stop_reason` equals `refusal`, since a refusal that precedes any output looks exactly like this.